Cars arrive at and leave a used-car dealership's lot all week, so the stock descriptions given to its sales assistant are refreshed often. The sales guidelines and lookup functions hardly ever change, and the developer wants them to survive each refresh.

Prompt caching on the Claude Messages API handles this when the RAG documents (retrieved reference text) get their own breakpoint. In Python, they go in a second `system` text block after the cached instructions:

```python
system=[
    {"type": "text", "text": GUIDELINES,
     "cache_control": {"type": "ephemeral"}},
    {"type": "text", "text": STOCK_DOCS,
     "cache_control": {"type": "ephemeral"}},
]
```

Replacing `STOCK_DOCS` leaves the tools cache and the instructions cache valid, because both come earlier. The conversation segment comes after the documents, so it is still invalidated. On Claude models with preserved thinking, a request that edits earlier content can return a 400 error when it sends thinking blocks back; mid-conversation updates there belong in a new message.